Bradley Axen, Head of AI Capabilities at Block (the company behind Square and Cash App), told Anthropic in an interview published October 8, 2026 that Block keeps certain actions in human hands. In his words, "Some things are so critical that you need guarantees, and we're not ready to let LLMs loose on our codebase." Block therefore always leaves merges to main and deploys to production to people, along with related changes such as feature flags.